**I tried to recall whether `ant` has a CSV or table output mode. Does it?**

Neither appears among the choices. The `--format` global flag of the Anthropic CLI (`ant`) has seven values: `auto`, `json`, `jsonl`, `yaml`, `pretty`, `raw` and `explore`. The default is `auto`, which produces indented JSON. `explore` is an interactive TUI, and at a terminal it opens for list and retrieve commands when you leave `--format` out.

For row-like output that another tool can read, narrow the fields with a GJSON path and ask for `jsonl`, the format recommended for reading lists and streams in scripts:

```sh
ant beta:agents list --transform '{id,name,model}' --format jsonl
```